**Access menu options for artifacts on Claude Team and Enterprise**

The menu that sets who can open a Claude artifact has three options on Team and Enterprise plans: "Only people invited," "Anyone at [your organization's name]," and "Anyone with the link." It shows "Only you" when you haven't added anyone. "Anyone with the link" works only when the External sharing setting is on or an Owner has allowed that particular artifact. Owners and Primary Owners can't turn it on if the organization has a HIPAA-ready configuration.